A school district's systems administrator is happy for staff to have Claude save documents to SharePoint, but doesn't want web pages appearing on sites unreviewed. In Claude Desktop 19.9903.0 or later, the local Microsoft 365 connector publishes HTML pages with its two file-saving tools, so the control is `toolPolicy`, the per-tool approval setting in the connector's `managedMcpServers` entry.

If a prompt is enough, she sets both tools to `"ask"`, and Claude asks before publishing:

```json
{
  "toolPolicy": {
    "sharepoint_upload_file": "ask",
    "sharepoint_update_file": "ask"
  }
}
```

If publishing must stop entirely while file saving continues, she blocks a different tool:

```json
{
  "toolPolicy": {
    "sharepoint_get_lists": "blocked"
  }
}
```

The second option has a cost: blocking `sharepoint_get_lists` takes away the SharePoint list tools too.